Fast mode in Claude Code has a fallback when it is used on Google Cloud. Google Cloud can refuse fast mode, and when that happens Claude Code falls back to standard speed. Anthropic described this behavior in its November 10, 2026 changelog entry, which announced fast mode support on Google Cloud with Claude Fable 5.2 in the Global, US, and EU regions.